Two products come out of the same data-analytics shop. One writes chart captions entirely on the shop's servers. The other lets clients run their own notebook scripts, which call Claude from code that the shop doesn't fully control. Both charge usage to the client, and the developer must decide which needs long-lasting access to each client's tokens.

In Linked billing (beta, Claude API), the **Offline access** setting on an OAuth app's **Permissions** tab enables refresh tokens, which renew a customer's access token after it expires within 1 hour. How the back end bills decides the setting:

- **Caption writer:** it bills only with the operator service account's own credential, so **Offline access** stays off.
- **Notebook runner:** it bills with customers' own access tokens, each limited to one customer, so it is turned on.

Wanting every billed request to use the customer's own token is also a reason to turn it on.